A platform engineer routes Claude Code traffic through a network endpoint that refuses any client unable to present its own certificate. She was issued a certificate file and a password-protected private key, and needs Claude Code to use them.

This arrangement is mTLS, or mutual TLS authentication, and Claude Code configures it with environment variables. `CLAUDE_CODE_CLIENT_CERT` takes the path to the client certificate file. `CLAUDE_CODE_CLIENT_KEY` takes the path to the client private key file. Because her key is encrypted, she also sets the optional `CLAUDE_CODE_CLIENT_KEY_PASSPHRASE`.

```bash
export CLAUDE_CODE_CLIENT_CERT="/home/dana/certs/client.pem"
export CLAUDE_CODE_CLIENT_KEY="/home/dana/certs/client-key.pem"
export CLAUDE_CODE_CLIENT_KEY_PASSPHRASE="her-passphrase"
claude
```

If she places the paths under `env` in a `settings.json` file instead, they must be absolute, since no shell expands `~` or `$HOME` there.